A workload that relies on fast mode, message threads, or Claude Managed Agents sessions cannot add the batch discount on top. None of those three features combines with the Batch API, the Claude Platform route that halves token prices for work that can wait up to 24 hours. Most other cost levers work alongside batching.